**Annotated listing: reading a context editing request in C#**

The program below calls the Claude API through the Anthropic C# SDK with context editing, a beta feature, turned on. Numbered comments match the notes that follow.

```csharp
using Anthropic;
using Anthropic.Models.Beta.Messages;

AnthropicClient client = new();

var response = await client.Beta.Messages.Create(new MessageCreateParams
{
    Model = "claude-opus-5-6",
    MaxTokens = 4096,
    Betas = ["context-management-2025-06-27"],                // 1
    ContextManagement = new BetaContextManagementConfig       // 2
    {
        Edits = [new BetaClearToolUses20250919Edit
        {
            Trigger = new BetaInputTokensTrigger(30000),      // 3
            Keep = new BetaToolUsesKeep(3),
            ClearAtLeast = new BetaInputTokensClearAtLeast(5000)
        }]
    },
    Messages = [ new BetaUserMessageParam { Content = "Summarize the build logs." } ],
});

Console.WriteLine(response.StopReason);                       // 4
Console.WriteLine(response.Usage.OutputTokens);
```

**Note 1.** The flag follows the edit type. `BetaClearToolUses20250919Edit` goes with `context-management-2025-06-27`. Compaction has a flag of its own, `compact-2026-01-12`, which belongs to `BetaCompact20260112Edit` and is the wrong choice for this listing.

**Note 2.** The nesting has three levels. The request's `ContextManagement` property takes a `BetaContextManagementConfig`, that config has an `Edits` list, and the edit is an item in the list.

**Note 3.** `Trigger`, `Keep` and `ClearAtLeast` are each optional. The values 30000, 3 and 5000 are example values, and any of the three lines can be left out.

**Note 4.** These property names come straight from the JSON fields `stop_reason` and `output_tokens`, converted to PascalCase. That conversion is the general rule for C# properties in this SDK. Running `strings` over `Anthropic.dll` in search of the snake_case spelling is a dead end, because the DLL stores those names in a different way.